Priya, a growth marketer, wants to tailor onboarding emails to what new users do in the app. Before asking whether the privacy policy covers it, she wonders which details to include.

Direct query mode of the policy-monitor skill, in the privacy-legal plugin of the GitHub repository anthropics/claude-for-legal, checks a described practice against the current policy:

```
/privacy-legal:policy-monitor "We want to start using behavioral data to personalize onboarding emails"
```

The skill tells Claude to extract six things from the description: what data is collected or processed, the purpose, who else is involved (vendors, partners, third parties), who the data subjects are, whether there is automated decision-making, and whether any new disclosure to data subjects is required. Priya extends her sentence to cover as many of these as she knows, since a vague description prompts a clarifying question first.